**Which release brought MCP Tunnels and dreaming**

Support for MCP (Model Context Protocol) Tunnels and support for dreaming reached the Amazon Bedrock package of the Anthropic C# SDK on the same day, 2026-07-16. Both were API features of a single release, Anthropic.Bedrock 0.11.0. Builds at version 0.10.0 or below were published before either one was added.